**`claude-opus-5-5` and `anthropic.claude-opus-5-5` in token-counting requests**

`claude-opus-5-5` is the unprefixed model ID used in Anthropic's sample Claude Token Count API requests for Google Cloud (Anthropic managed), Google Cloud (Google managed) and Microsoft Foundry:

```json
"model": "claude-opus-5-5"
```

The Amazon Bedrock sample is different, since it adds an `anthropic.` prefix to the ID:

```json
"model": "anthropic.claude-opus-5-5"
```

All three of the Google Cloud and Foundry samples leave that prefix off.